An install that still relies on a certificate authority (CA) starts failing requests as soon as the CA is revoked, and keeps failing until an Owner re-adds it or you replace it. So when a Claude Enterprise MCP tunnel has no room for a new CA, work with an Owner to revoke only an unused certificate. Then rerun setup, or add the cluster or host again if the failed install was removed, and finish with a tool call as a test. The setup log marks this situation with `maximum of 2 non-archived certificates`.